**The `id` and `created_at` fields of a project document**

`id` and `created_at` appear at the top level of the response from Get project document content, an endpoint of the Claude API's Compliance API. `id` is a string with the project document's identifier in tagged ID form. `created_at` is a string in date-time format that records when the document was created. A response excerpt with both fields:

```json
{
  "id": "claude_proj_doc_01Qr8StUvWxYzAbCdEfGhJjK",
  "created_at": "2025-03-12T18:22:41.123456Z"
}
```